**One question that separates Claude API features**

Does the feature need customer prompts or responses to be stored in order to work? Anthropic's APIs and features answer this differently. When storage is unavoidable, Anthropic's design goal is to keep the retention footprint as small as possible. When storage is unnecessary, the feature becomes a possible candidate, though not an automatic one, for zero data retention (ZDR).